Unchanged output-token counts and latency between a run with a setting on and a run with it off probably mean the parameter is getting lost somewhere in the call chain. Two or three tasks are enough for the comparison, and it should happen before the full sweep grid is launched. The test applies once an eval harness has been patched to forward thinking or effort values, and it is prescribed by `references/sweep.md`, the parameter-sweep guide in the eval-audit-and-sweep Claude Code skill.